**Q: I've used Claude Code plugins for a while and always open a session just to install one. I assume that's required?**

It isn't. Claude Code can install a plugin directly from your shell, with no session started:

```shell
claude plugin install <plugin>@<marketplace>
```

When you're already in a session, the matching command goes at the Claude Code prompt:

```text
/plugin install <plugin>@<marketplace>
```

In both, `<marketplace>` is the catalog Claude Code installs the plugin from. Just match the form to where you're typing: the `claude plugin` version belongs at the shell prompt, and the `/plugin` version belongs inside a session. The slash form typed into a shell won't run.